**How long do a script's working files stay around?**

A sports statistics app has Claude pull match data through tools, write intermediate tables to files and print a summary. While writing internal architecture notes, the developer wants to record where those files live and how long they are kept.

The app uses programmatic tool calling on the Claude API, in which Claude calls the developer's tools from Python code (code execution tool version `code_execution_20260120` or later). The feature is built on the code execution infrastructure and uses the same sandbox containers as the code execution tool.

Container data is retained for up to 30 days. That covers execution artifacts and outputs, so both the intermediate tables and the script's printed output fall under the 30-day limit. The feature is not eligible for zero data retention.